`DocumentBlockParam` is the content block for documents in the Claude API C# SDK. A citable plain text document sets three of its properties: `Source` receives a `PlainTextSource` constructed with the text, `Title` names the document, and `Citations` receives `new CitationsConfigParam { Enabled = true }`. The block shares the user message's `List<ContentBlockParam>` with a `TextBlockParam` that asks the question.

```csharp
Content = new List<ContentBlockParam>
{
    new DocumentBlockParam
    {
        Source = new PlainTextSource("The grass is green. The sky is blue."),
        Title = "My Document",
        Citations = new CitationsConfigParam { Enabled = true },
    },
    new TextBlockParam { Text = "What color is the sky?" },
},
```